A contributor who wants to add a review rule for hand-written code in the Anthropic SDK for Python has one place to put it: under the heading "This repository's own rules". Everything outside that heading is written by a generator, so edits to it should be made in the generator instead. The document organized this way is REVIEW.md in the anthropics/anthropic-sdk-python repository on GitHub. It tells reviewers what to raise as "Important" in addition to functional bugs, and what to leave unreported.